**One `bash` shell per thread in cloud environments**

`bash` calls from all the scripts of a thread go to the same shell when a Claude Managed Agents session with async tools runs in a cloud environment. As a result, a call can wait until the running one ends. The working directory and environment variables can persist from call to call, even between different scripts. That persistence is not dependable, because the shell can restart at any time.